An auction house uses a Python script to draft lot descriptions with Claude. The script crashes with a traceback on any API failure, and the cataloguers can't tell what went wrong. The developer wants a clear message for each kind of failure.

With the latest version of the Anthropic Python SDK, the call goes inside `try`, and the `except` branches run from narrow to broad:

```python
client = anthropic.Anthropic()

try:
    client.messages.create(
        model="claude-opus-5-6",
        max_tokens=1024,
        messages=[{"role": "user", "content": "Describe an oak writing desk."}],
    )
except anthropic.EnforcedSpendLimitReachedError as e:
    print("Monthly spend cap reached:", e.api_message)
except anthropic.RateLimitError as e:
    print("Rate limited. Request ID:", e.request_id)
except anthropic.APIConnectionError:
    print("Connection failed")
except anthropic.APIStatusError as e:
    print(e.status_code, e.api_message)
```

The first branch matches one error code, `enforced_spend_limit_reached`. The second takes any other 429. The third handles failures with no response, and the fourth receives every other error response. The spend-cap code arrives with a 429, so swapping the first two branches would send it to the wrong one.